A vault is what a Managed Agents session references to supply credentials for Model Context Protocol (MCP) servers. The servers themselves are declared on the agent, and because each session points to a vault, the agent definition contains no secrets. Claude's Messages API follows another pattern through its beta MCP connector: every request passes an `mcp_servers` array, and a server that needs an OAuth token receives it in the optional `authorization_token` field of its entry.

```json
{
  "type": "url",
  "url": "https://example-server.modelcontextprotocol.io/sse",
  "name": "example-mcp",
  "authorization_token": "YOUR_TOKEN"
}
```